**Blocking sideloading through command-line flags in Claude Code**

Claude Code has CLI flags that sideload plugins, subagents, and MCP servers. An organization that wants those flags rejected does so through its managed settings, because the control is not allowed in `~/.claude/settings.json`, `.claude/settings.json`, or `.claude/settings.local.json`. The enterprise setting that rejects all three kinds of sideloading flag is named `disableSideloadFlags`.